**I added the beta header, but a 429 still came straight back. Is fallback broken?**

*My Claude API calls send `server-side-fallback-2026-07-01`. I assumed any failure would now move to a backup model.*

Two assumptions need correcting. Server-side fallback is a beta feature in which the API retries a refused request on another model and returns one response. Its only trigger is a refusal from a safety classifier, so a rate-limit error doesn't start it. The beta also does nothing alone: the request must include the `fallbacks` field.

```json
"fallbacks": "default"
```

With `"default"`, the refusal's category selects the model, and some categories are excluded, so their refusals stand. The feature is in beta on the Claude API and on Claude Models on Google Cloud (Anthropic managed), for supported models such as `claude-opus-5-6` and `claude-sonnet-5-6`.